**With the CarGurus plugin for Claude, I assume I have to give exact filters like make, model and price. A vague request won't work, right?**

That assumption is mistaken. The CarGurus plugin for Claude accepts two kinds of search. One uses specific criteria such as price, make, model or mileage, which suits a shopper who already knows what they want. The other starts from a broader need. The plugin's Claude marketplace listing gives three examples of this looser style: "cars that are safe in the snow," "great family cars," and "reliable commuter vehicles." A request that names no make or model at all is therefore still a valid way to search vehicle listings with CarGurus.